**Getting a finished spreadsheet out of an agent session**

A school scheduling product uses Managed Agents to build each term's timetable. The developer has been asking the agent to print the whole table in its reply, then parsing that text back into a spreadsheet, which breaks often.

Managed Agents has an output location for this purpose. Files that the agent writes to `/mnt/session/outputs/` can be downloaded with the Files API. He instructs the agent to save the timetable in that directory and fetches the file afterward.

The directory differs from `/mnt/session/uploads`, where mounted input files are read-only. To find the output, he lists files with `scope_id`, which limits a list to one session's files under a Managed Agents beta header. In the Python SDK, that listing goes through `client.beta.files`, with the beta passed in `betas`.